"Industry Jargon Management" is a heading in the brand-review skill of the marketing plugin, published in Anthropic's knowledge-work-plugins repository. It calls for four things. A brand should define which technical terms the audience understands without explanation, list jargon that should always be defined or replaced with plain language, specify which acronyms need to be spelled out on first use, and keep an audience-specific glossary for terms that mean different things to different readers.